**What permission does each Covered Model need if we want to stay on Legacy ZDR? Short version, please.**

Covered Models normally require 30-day data retention. Under legacy zero data retention (Legacy ZDR), the condition varies by model:

* **Claude Fable 5, 5.1, 5.2 and Claude Mythos 5, 5.1, 5.2:** unavailable unless Anthropic expressly authorizes them.
* **Claude Opus 5.6:** your organization has to be eligible, and not every Legacy ZDR organization is.

There is also an application route. An organization that already has Legacy ZDR can apply for a data retention exemption to use supported Covered Models under it for internal use. The application covers three platforms: the Claude API, Claude Platform on AWS, and Claude Models on Google Cloud (Anthropic managed).